Three needs point a Claude developer toward the same feature. One is fitting Claude to the tasks of a specific domain. Another is writing guidance a single time and having it applied automatically afterward. A third is tackling a complex, multistep job by combining separate capabilities. Specializing Claude, cutting repetition and composing capabilities are the main benefits of Agent Skills.